**Using `user.interrupt` to stop a Claude Managed Agents session on Google Cloud**

`user.interrupt` is the event that starts the procedure for stopping a running Claude Managed Agents session on Claude Models on Google Cloud (Anthropic managed), the Anthropic-run Claude API reached through a Google Cloud project. The steps are:

1. Send the session a `user.interrupt` event, and don't follow it with a `user.message` event.
2. Wait for the session's status to become `idle`.
3. Archive or delete the session if you no longer need it.